**When complaints and logs disagree**

Users may describe a feature as slow even though logs record a fast average response time. Resolving that gap takes two kinds of evidence: qualitative feedback, which captures what people say, and usage data, which captures what they do. Connecting them yields the most powerful insights. In the Claude app, the way to do this is to upload both the feedback analysis and the usage analytics to a Claude Project, then ask Claude to work out what is behind the discrepancy.